**Q: Writing an MCP client. How do I decide which permissions to ask for in the OAuth request? Just grab everything the server lists?**

A: Only as a fallback. A Model Context Protocol (MCP) client on an HTTP-based transport picks its scopes, the permissions it requests, in three tiers.

First, it should request the scopes named in the `WWW-Authenticate` challenge of the server's `401 Unauthorized` response, such as `scope="mcp:tools"`.

If the challenge names none, the client should request everything in `scopes_supported` from the Protected Resource Metadata document, the RFC 9728 document that describes the MCP server:

```json
"scopes_supported": ["mcp:tools"]
```

If `scopes_supported` is missing too, the client leaves the `scope` parameter out of the authorization request.